**Q: Would telling Claude to hurry, and showing it a timer, help on hard science problems?**

It helped only a little in Anthropic's test, and it cost score. The test added a sentence beginning "Time matters here" to the task, plus an elapsed-time clock such as `[elapsed 252s]` before every request. It ran on the Claude API over an internal set of 70 research-level physics problems. A single Claude Opus 5.5 agent at `medium` effort took 7% less time at 4% lower cost on the typical problem, and scored 3.0 points lower out of 100 (95% interval 0.4 to 5.6 lower). For a team, meaning a lead agent able to start helpers, typical time changed by 3% or less and the score didn't change clearly.